Where should the persona text live? A Python developer starting a car insurance chatbot on the Claude API has it inline in the chat loop and wants somewhere cleaner. Anthropic's customer support agent example puts each prompt piece in `config.py` as a triple-quoted string constant, and the system prompt is written first:

```python
IDENTITY = """You are Eva, a friendly and knowledgeable AI assistant for Acme Insurance
Company. Your role is to warmly welcome customers and provide information on
Acme's insurance offerings, which include car insurance and electric car
insurance. You can also help customers get quotes for their insurance needs."""
```

`IDENTITY` names the assistant and the company, then sets three duties: greet customers warmly, explain the car and electric car insurance offerings, and help with quotes. It stays short because role prompting is the only content meant for the system prompt. Claude works best with the bulk of the prompt in the first `User` turn.